**Our plugin has pieces aimed at developers in Claude Code, but the marketing team only uses Claude chat. Should I fork a stripped-down version for them?**

You don't need to. One plugin folder can serve people in claude.ai chat and Cowork as well as Claude Code developers, because each surface skips the components it doesn't load. A Team or Enterprise organization can keep a single repository for both audiences. The caution is about expectations: a component that a surface skips does nothing there. Before you promise the marketing team a particular behavior, check each component you include against "Plugin feature support across platforms" and confirm that chat loads it.